**Code review: a one-size onboarding script for EFS end customers (Python SDK)**

A platform that serves Claude Models on Google Cloud (Google managed) to its own customers ("end customers") submitted this function. It onboards customers to Enterprise Frontier Safeguards (EFS), a beta feature that Google Cloud calls Preview, which stores retained prompts and responses in a Cloud Storage bucket in the platform's project.

```python
import anthropic

def onboard(name, list_id, workspace_id):
    client = anthropic.Anthropic()
    profile = client.beta.user_profiles.create(
        name=name,
        policy_attestations={
            "efs_edc_20261119": {
                "type": "list",
                "eligibility_list_id": list_id,
            },
        },
        workspace_id=workspace_id,
        betas=["platform-efs-attestation-2026-11-05"],
    )
    return profile.id
```

**Comment 1: it always creates.** A user profile is the per-customer record whose ID travels with each request. Some of our customers already have one. For them, mark the existing profile as eligible and skip `create`.

**Comment 2: API buyers need another argument.** This call suits a new customer who uses our product and our bucket. A customer who buys API access from us gets a profile created with `access_type="passthrough"`. The Java and PHP spelling is `accessType`, and C# and Go use `AccessType`.

**Comment 3: two cases should stop the script.** If the customer serves Claude onward to customers of their own, the customer eligibility rules govern onboarding. If the people using our product can't prompt the model, the rules for such products govern it. Route both to someone who will apply those rules.

**Comment 4: a returned ID is not permission to send traffic.** On the models that EFS covers, our EFS project refuses any request that lacks an active profile. Retrieve the profile and confirm that `programs.efs.status` is `active` first. For the same reason, our internal traffic and our customers without EFS belong in other projects.